The NIH/FDA protocol template in the clinical-trial-protocol skill (Anthropic's anthropics/healthcare repository) has a conditional guideline on reproductive status, a term it illustrates with pregnancy, lactation and reproductive potential. If reproductive status is an eligibility criterion for the trial, the protocol should provide specific contraception requirements. Licensed hormonal methods and barrier methods are the examples that the template gives.